**Self-test: where to turn for Claude Platform cost answers**

**1. A finance partner asks for today's per-token rate for Claude Sonnet 5.5 and Claude Fable 5.2. Where is it?**
On the Claude Platform Pricing page, platform.claude.com/docs/en/about-claude/pricing. It gives current per-token pricing and covers every Claude model.

**2. Claude API spend must fall, and quality cannot. Which lever comes first?**
Prompt caching. Among the free wins, the levers that reduce spend while leaving quality alone, Anthropic's cost and intelligence guide calls it the largest. The prompt caching documentation explains setting it up, how long caches last and how to diagnose them.

**3. True or false: one cache-read price can be used to estimate savings on any Claude model.**
False. The price of a cache read differs by model.

**4. A team worries that one long-running agent session could cost too much. Which feature fits, and on which product?**
Session budgets, a feature of Claude Managed Agents described at platform.claude.com/docs/en/managed-agents/budgets. They exist to bound the cost of a single session. The amount is entered in cents, so a $5 budget is "500".

**5. Which two multimodel patterns does Anthropic's webinar "Building on the Claude Platform" walk through?**
The advisor and the orchestrator, the two shapes in which Anthropic measured adding a second model. The webinar is at anthropic.com/webinars/building-on-the-claude-platform-claude-fable-5-and-model-orchestration-patterns.

**6. Is a multimodel architecture a free win like caching?**
No. It is a tradeoff between cost and intelligence, and a narrower lever. In Anthropic's measurements, prompt caching was usually the largest lever.